**Network hosts for the local GitHub connector**

The local GitHub connector in Claude Desktop on third-party inference calls GitHub from the device, so devices need outbound HTTPS beyond the app's base egress hosts. The hosts depend on the GitHub deployment:

- github.com: `github.com` for OAuth device-flow sign-in and `api.github.com` for GitHub API calls.
- GitHub Enterprise Server: the instance's own host instead.
- GitHub Enterprise Cloud tenant on `ghe.com`: `<tenant>.ghe.com` and `api.<tenant>.ghe.com` instead.

GitHub data requires no egress to any Anthropic host.